A system-role message added to `messages[]` changes a Claude API agent's instructions mid-session while the prompt cache's cached prefix stays intact. Its shape is:

```
{"role": "system", ...}
```

The alternative, editing the system prompt itself during the session, invalidates the cache. No beta header is required for the appended message. It is limited, however, to models that support mid-conversation system messages.